During a cleanup of shared Claude Code configuration, a platform administrator named Ilse finds entries written as `Task(...)` in the team's settings and in several agent definitions. Newer material she reads mentions an Agent tool instead, and she suspects that these entries are dead.

They are still valid. The `Task` tool, the one that started subagents, is now called the Agent tool. A subagent is a specialized assistant that works on a delegated task in its own context window and returns a summary to the main conversation. The rename did not break existing configuration: `Task(...)` in settings and in agent definitions still works.

Ilse can keep those entries in place and should not delete them as obsolete. When she looks up how Claude Code starts subagents, she searches the docs for "Agent tool".